`archive` on a Claude Managed Agents memory store, a public beta collection of text files that persists across sessions, can't be undone, as no unarchive operation exists. Afterward the store can't be attached to new sessions, the store itself can't be updated, and its memories (the individual files) can't be created or updated. Sessions that already had the store attached keep the attachment, though the store rejects new memory writes.